**Q: I'm new to Omni, and my team already has a pile of documents and folders in it. Which tools in the Claude plugin deal with that existing material?**

Four of the 24 tools in the Omni Analytics plugin for Claude are content and document tools: `searchContent`, `listDocuments`, `listDocumentQueries` and `getFolder`. They appear together in the plugin's tool list, right after `runSavedQuery` and just before `pickModel`. Exploring "the content your team already built" is one of the uses that the Omni Analytics marketplace listing names, alongside asking business questions, building new dashboards and custom apps, and setting up schedules and routines.